**What `CLAUDE_CODE_SUBPROCESS_ENV_SCRUB=1` removes or trims**

`CLAUDE_CODE_SUBPROCESS_ENV_SCRUB=1` tells Claude Code to clean the environments of subprocesses such as Bash commands, hooks, and stdio MCP servers. In v2.1.251 and later it treats these example variables as follows:

- `ANTHROPIC_API_KEY`, `AWS_SECRET_ACCESS_KEY`, and `CLAUDE_CONFIG_DIR` are removed.
- `NPM_TOKEN` and `DB_PASSWORD` are removed because their names look like credentials.
- A `DATABASE_URL` holding a password is removed because its value looks like a credential.
- A `PIP_INDEX_URL` or `NPM_CONFIG_REGISTRY` holding a password is kept, with the username and password cut out of the URL.